A stored guest policy of `restrict` on a channel where Claude is off can trace back to how Claude was added. If the channel is shared with another organization (a Slack Connect channel) and Claude couldn't confirm that a full member of your organization added it, the channel can be set up in Claude Tag with that policy. Claude Tag read-only mode doesn't stop this. The Claude Tag API is in beta and restricted to Claude Enterprise organizations.